**Before wiring up my own source of regulatory filings for a finance agent: does anything built into the Claude API help with SEC data?**

Look at the web search tool first. On May 18, 2026, it began returning richer SEC filing data. The update made it easier to ground finance work in primary sources with citations, and three uses were named for it: financial research agents, earnings analysis, and due-diligence workflows. Your finance agent falls under the first of those, so test what the web search tool returns for the filings you need before building something separate.